**What `This user profile already has an active connection` asks of the developer**

`This user profile already has an active connection` opens the description of `user_profile_already_linked` when the profile an app sent is connected to another organization. In Claude Platform OAuth linked billing (beta), the person might be signed in to an account that can't approve for the linked one. Ask the customer before acting, because unlinking stops billing them. If they stay, keep the connection, and have an Admin or Billing member of the linked organization give any needed approval with the same profile. If they want to switch, move them to another organization.